An engineering manager opens a scanner report with a long list of alerts, many of them apparently repeats, and must decide what her three developers should fix this week. Anthropic's triage feature is meant for this decision. It is available in Claude Security and as the open-source Triage skill, and it accepts raw findings from any scanner.

Anthropic's cybersecurity page describes what Claude does with those findings. It reads the surrounding code to confirm exploitability, meaning whether the reported flaw can really be used in an attack. It deduplicates by root cause, so alerts that stem from one underlying flaw are grouped rather than counted separately. It then ranks the findings by precondition and impact. The purpose, in Anthropic's description, is that engineers can focus and work on real issues first.